The session at claude.com/code-with-claude/session/tyo-ext-evals-for-taste, part of Code w/ Claude Tokyo, concerned a rubric-driven, replayable eval system, where "eval" is short for evaluation. Its description says that the system went on to become something more than it first was: it "evolved into dev flywheel powered by real user dissatisfaction signals." In other words, the description presents dissatisfaction from real users as what drove this development flywheel.